**We're porting our PHP Claude integration to Microsoft Foundry. Does the SDK's refusal retry come along?**

Plan to write that retry yourself. The SDK's client-side helper, `RefusalFallbackMiddleware`, works by retrying `->beta->messages` calls after a refusal. Through at least version 1.22.0 of the Anthropic PHP SDK, `Foundry\Client` has no `->beta`, which leaves the middleware with no call to retry. The same limit applies to `MantleClient`, the Amazon Bedrock client. Your own code can detect the refusal from the stop reason and then send the request again to a fallback model, written as that provider's model ID:

```php
if ($message->stopReason === 'refusal') {
    // resend the request with the fallback model
}
```